Two figures define one of the case studies that Anthropic highlights for Claude in healthcare: 66% and 99%. The first is the reduction in clinical data processing time, and the second is the accuracy achieved alongside that reduction. Anthropic reports both numbers in a short summary on its healthcare solutions page, where the company using Claude to reach them is identified as Carta Healthcare.